The Layers list in a design made with Claude shows the name of the design system component that Claude used. Select the part of the design in question: its outline is a different color, and the component's name appears in Layers. A design system is the reusable record of a brand's colors, type and components, and it is in beta on Pro, Max, Ultra, Team and Enterprise plans but not available on the Free plan.